Two requests to the same Claude model can finish in different amounts of time, because prompt length, output length and thinking effort all affect actual latency. To rank models against each other, Anthropic gives each a label relative to the current lineup: Moderate for both Claude Fable 5.2 and Claude Opus 5.6, Fast for Claude Sonnet 5.6, and Fastest for Claude Haiku 5.5. That relative ranking is called comparative latency.